**Choosing a Skill in LinkedIn Ads Skills by PaidSync.ai**

LinkedIn Ads Skills by PaidSync.ai is a Claude marketplace plugin for LinkedIn Campaign Manager. Four of its skills each answer a different question an advertiser might bring. The descriptions below follow the plugin's listing.

**If the question is whether the conversion numbers can be trusted,** use `linkedin-conversion-tracking-check`. It tests whether LinkedIn is counting the same things the business counts. That includes confirming that the Insight Tag and the Conversions API are set up, and that every conversion is enabled, given a type, given a value and attached to the correct campaigns.

**If the question is where money is going without a return,** use `linkedin-wasted-spend`. It looks for campaigns and ads that carry cost yet show no leads or conversions, and for budget spent on job titles, seniorities and companies that fall outside the ideal buyer.

**If the question is what happened over a period,** use `linkedin-results-recap`. It writes up results in plain words, setting spend, leads and website conversions against both the target and the period before. It also explains what moved those figures and names the campaigns, ads and audiences responsible.

**If the question is what to launch next,** use `linkedin-campaign-build`. Starting from a short brief, it plans a complete campaign: the campaign group, the objective, and targeting by job title, function, seniority, company and industry, together with exclusions and audience size.